**`external_storage_id` fields in the workspace list**

The `external_storage_id` fields, found under `inference_data_privacy` on a workspace, let you tell which workspaces a failing customer-owned storage bucket affects. List your workspaces through the Claude Admin API with `include_default=true`, and send the `anthropic-beta: efs-2026-10-01` header. A workspace is affected when one of those fields holds the bucket's ID, the `estrg_`-prefixed value that a storage event carries in `data.id`.